`--debug` is a global flag of the `ant` CLI, Anthropic's command-line tool for the Claude API, so it is accepted by any command. It applies to ordinary resources such as `models` and to beta resources under the `beta:` prefix such as `beta:agents`. During troubleshooting it shows exactly what the CLI sent to the Claude API and what it received in return.

```bash
ant --debug models list
ant --debug beta:agents list
```